**Q: An Owner just handed me a setup token for our Claude Enterprise MCP tunnel. We deploy with Helm. Where does it go, and what if an old one is still around?**

It goes into a Kubernetes Secret named `tunnel-setup`, under the key `setup-token`. The first command below deletes any existing Secret of that name, and `--ignore-not-found` covers the case where there isn't one. The rest reads the token at a prompt and pipes it to `kubectl`:

```bash
kubectl -n mcp-tunnel delete secret tunnel-setup --ignore-not-found
(
  printf 'Setup token: '; read -rs TOKEN; echo
  [ -n "$TOKEN" ] && printf %s "$TOKEN" |
    kubectl -n mcp-tunnel create secret generic tunnel-setup \
      --from-file=setup-token=/dev/stdin
)
```

Paste the token when asked. On success, `kubectl` prints `secret/tunnel-setup created`. Substitute your install's name if it isn't `mcp-tunnel`.